Per-environment federation rules are the recommended layout when Google Cloud workloads use Workload Identity Federation (WIF) to call the Claude API. A federation rule matches claims in a Google-signed identity token and targets an Anthropic service account. Creating one rule for production and a separate rule for staging means either can be revoked without affecting the others. No extra issuer is needed for this, because the single issuer `https://accounts.google.com` covers Cloud Run, Compute Engine, Cloud Functions, App Engine and GKE with Workload Identity.